**"Extension settings" in Claude in Chrome**

"Extension settings" is the menu item in Claude in Chrome that opens the Permissions page, where you manage Claude's access to specific sites. To reach it, click the Claude extension icon, click the three dots in the upper right corner of the side panel, and select "Extension settings." Claude in Chrome is available on paid plans: Pro, Max, Ultra, Team, and Enterprise.